A paralegal supports two recently closed acquisitions. The deal lead on one of them asks for a spreadsheet file showing only the counterparty approvals, without the rest of the plan, and the paralegal must be sure it comes from the right transaction.

The `--export` mode of the integration-management skill handles this. The skill is a post-closing M&A tracker in the corporate-legal plugin of Anthropic's anthropics/claude-for-legal repository. Export accepts two options: `--format`, which is `csv` or `table`, and `--section`, which is `all`, `consents`, `contracts` or `workplan`. The skill also takes `--deal [code]` to specify the deal.

For this request the paralegal runs:

```
/corporate-legal:integration-management --export --format csv --section consents --deal [code]
```

The deal's own code replaces `[code]`. Switching to `--format table` gives a table instead of CSV, and `--section all` exports everything rather than a single part.